Marta runs operations for a design agency. She wants Claude to use the tools on the agency's hosted asset server, which accepts an API token in a request header. She has started writing a plugin because she assumes every such server needs one.

She can stop writing it. In Claude Tag, the **MCP Connector** credential type connects a custom MCP server without a plugin, using either a sign-in or fixed headers. A token in a header is the fixed-headers case, so Marta adds a custom connector, sets **Credential type** to **MCP Connector**, and enters the header.

A plugin is for a server that needs a credential type other than a sign-in or fixed headers, such as **OAuth 2.0 client credentials**. In that setup the plugin declares the server and a custom connector holds the credential.